**Can I give Transcripts and Safety Cases a bucket of their own via the Admin API, separate from the one that holds Sealed Safety Data?**

Use one bucket for both. With Enterprise Frontier Safeguards (EFS, in beta), you send a workspace's Transcripts and Safety Cases to a customer-owned bucket by setting `inference_data_privacy.transcripts_storage` to type `external` with the same ID as `safeguards_storage`. The Claude Console calls this field **Safety Case and Transcript storage**.

The bucket has to be one that can receive them. On Claude Platform, role names that start with `anthropic-efs-<RoleDigest>-` mean that it can, and fixed names such as `anthropic-efs-ingest` mean that it can't.

Both storage fields can go in a single request. If a check fails on either field, Anthropic stops the whole request.